"Can we ask our developers how their sessions went and collect the answers in our own telemetry?" The question comes from a developer-experience analyst at a large enterprise. Her company uses Claude Code and gathers its data through OpenTelemetry (OTel), and she wants the survey about session quality turned back on so that she has responses to study.

The answer is an environment variable that Claude Code 2.1.136 added:

```
CLAUDE_CODE_ENABLE_FEEDBACK_SURVEY_FOR_OTEL
```

It re-enables the session quality survey, and it is meant for enterprises that capture the responses through OpenTelemetry, which matches her setup. She asks the team that manages developer environments to set this variable and to check that Claude Code is at 2.1.136 or later, the version in which it was introduced.